**Decision guide: choosing an MCP transport in Claude Code**

Claude Code connects to outside tools through Model Context Protocol (MCP) servers, and each server uses a transport, which is the channel Claude Code uses to talk to it. MCP servers aren't specific to Claude Code, so a vendor's instructions may target Claude Desktop, Cursor or another MCP client. What those instructions contain usually tells you where the server runs:

- A URL such as `https://mcp.example.com/mcp` means a remote server.
- A launch command such as `npx -y <MCP_SERVER_PACKAGE>` means a server on your own machine.
- An `mcpServers` JSON block is configuration written for another client's settings file.

**Does the tool need direct system access, or is it a custom script?** Choose stdio. A stdio server runs as a local process on your computer and is ideal for both cases.

**Is the server remote?** HTTP is the recommended option. It is also the one to choose over WebSocket whenever you need OAuth, the `claude mcp add --transport` flag, or MCP events.

**Do you want a persistent two-way connection?** A remote WebSocket server holds one. Pick it only when none of the three needs above applies.

**Does the service offer only SSE?** SSE (Server-Sent Events) is deprecated as a transport, so use an HTTP server wherever one is available. For a service with nothing but an SSE endpoint, the ordinary HTTP command still works:

```bash
claude mcp add --transport http <name> <url>
```

Claude Code attempts HTTP first and moves to SSE when the server doesn't accept it. That automatic switch requires Claude Code v2.1.265 or later.